# Questions from operators of LLM gateways for Claude Code

**Why did `/advisor` stop being available in a developer's session?**
The gateway or its upstream may have rejected the advisor tool type or the advisor's `anthropic-beta` header value. After that, Claude Code omits it from requests to the same base URL, and `/advisor` stays unavailable until Claude Code exits.

**Does a rejected effort setting behave the same way?**
It lasts as long, but its scope is the model. After the upstream refuses `output_config.effort` or its `anthropic-beta` value, requests for that same model go without them until Claude Code exits.

**What has to pass through for MCP tool search?**
Three things travel together: the `defer_loading` fields, the `tool_reference` blocks and their `anthropic-beta` value.

**Can tool search survive `CLAUDE_CODE_DISABLE_EXPERIMENTAL_BETAS`, the variable that stops pre-release capabilities?**
It can on Claude Code v2.1.227 or later, if the organization keeps it on through managed settings. Claude Code then goes on sending the tool-search beta header, `defer_loading` fields and `tool_reference` blocks through a gateway set with `ANTHROPIC_BASE_URL`, or on a direct connection without the HIPAA configuration. The override does nothing on a cloud provider or when signed in through a Claude apps gateway, Anthropic's self-hosted gateway. It also does nothing in a session that gets the HIPAA configuration, where tool search stays off.

**How does the upstream learn which client sent a request?**
From v2.1.346, Claude Code can put a `cc_entrypoint` key in the JSON string in `metadata.user_id` on gateway requests. The value, such as `cli` or `sdk-ts`, is the client name from the system prompt attribution block. Forward `metadata.user_id` unchanged to pass it on. Requests work without the key, and `CLAUDE_CODE_ATTRIBUTION_HEADER=0` drops both the key and the block.